An arXiv ID, a DOI or an OpenReview link is enough for Claude to look up a particular machine learning or AI paper when the right connector is added. Without such an identifier, Claude can run a search instead, across papers, authors, venues, institutions and research directions. Both abilities come from Lacuna Research, a literature search connector listed on the Claude marketplace.